# Pre-launch checklist for a Claude API router that replays thinking blocks

Use this list before shipping a harness that moves one conversation between Claude models while preserving `thinking` blocks. Those blocks stay valid only if the conversation before them is unchanged, which the API verifies with a prefix check.

1. **One history.** Every model receives the same `messages`, with thinking blocks included. Item 5 is the only exception.
2. **Binding settings stay on.** The beta header and the `block_binding` field remain in the request across the switch. The object is accepted wherever the request's `thinking` type allows it. On every model that runs the check, that type is `adaptive`.
3. **Matching `system` and `tools`.** If one model checks another's blocks, both get the same prompt and tool list. A model outside that relationship can keep its own, unchanged from turn to turn.
4. **A `thinking` setting each model accepts.** A rejected configuration returns a 400 from request validation, and the error text names the field. It is not a binding failure, so correct the setting and leave `messages` alone.
5. **System-role support.** Mid-conversation `role: "system"` messages work only on models that the Mid-conversation system messages page lists. Claude Sonnet 5, for example, is not listed, so it also cannot take `tool_addition`, `tool_removal` or `clear_at`. Filter at send time:

```python
def messages_for(history, accepts_system_role):
    if accepts_system_role:
        return history
    return [m for m in history if m["role"] != "system"]
```

The stored `history` is never modified, and a model that accepts these messages gets all of it again. Instructions and tools still in force go in the non-accepting model's top-level `system` and `tools`.

6. **Diff review.** The request comparison script `prefix_diff.py` can flag the switch pairs from item 5. If the omitted messages are the only difference, dismiss the flag.